**Q: Part of my Claude message batch came back `errored`, and it's exactly the requests that use a remote MCP server. Does the Batches API reject those?**

The Message Batches API accepts `mcp_servers`, the parameter of the beta MCP connector that names remote Model Context Protocol (MCP) servers. MCP tool calls in a batch are priced the same as those in regular Messages API requests.

The pattern you describe matches what happens when your organization's **Allow access to the MCP connector** setting is off: each request in the batch that includes `mcp_servers` gets an `errored` result. Ask an organization admin to check the **Capabilities** page of the Claude Console. If they turn the setting back on, it can take up to an hour to apply, so leave time before resubmitting.